Memories in Claude Managed Agents are stored as files. Developers can export those files, and they can manage them independently via the API. Anthropic presents the file format as the reason developers keep full control over what their agents retain, and it describes these memories as portable for production-grade agents.